**Q: I've been parsing the tool result text to show subagent reports in my TypeScript Agent SDK app. Now I sometimes get a brief note where the report should be. What's going on?**

First, stop parsing that text: for the `Agent` tool, `tool_use_result` on the `SDKUserMessage` is an `AgentOutput`, and you should render from it.

The `content` of a `completed` result holds the subagent's report, except when the report is delivered through a `SubagentHandback` tool call. In that case `content` has just a short note about the hand-back. In auto mode on Claude Code v2.1.271 or later, that applies to every subagent producing a `completed` result, with forks as the exception, and the report reaches Claude as a separate message from the subagent.